To avoid overrunning its reserved tokens per minute, a concert ticketing site built its own counter that reroutes support bot calls once the allowance is nearly spent. The counter drifts and needs constant fixes.

The Claude API already does this rerouting. The site's reservation is a Priority Tier commitment, and requests beyond the committed capacity fall back to the standard tier automatically. Standard is the default tier, with best-effort availability. Leaving `service_tier` at its default, `"auto"`, on Messages API calls gives this behavior, and the response's `usage.service_tier` field reports which tier served each request.

Fallback does not lift the regular rate limits. Requests assigned to Priority Tier draw on both the committed capacity and those limits, and a request that would exceed the rate limits is declined. All of this applies to existing commitments only, because service tiers are legacy and commitments are no longer sold.